**A story that outgrows its own history**

Players of a text adventure built on the Claude API keep a single campaign going for weeks. The developer wrote a script that shrinks the history once it passes a size he picked, and he would like to stop maintaining it.

Compaction on the Claude API is the feature to evaluate. Three points shape the setup. It has a trigger config, the settings that govern when it is triggered. It is limited to supported models, so he must confirm that the game's model is among them. It also uses beta headers, which his requests need to carry.

The compaction page gives the setup, every way it can be triggered, the supported models and beta headers, and how streaming works with compaction. He can read it at `https://platform.claude.com/docs/en/build-with-claude/compaction.md`.